# Exercises with solutions: limits, prices, and model switches on Claude Fable 5.1

These problems use the launch figures of September 1, 2026. MTok means one million tokens.

**Problem 1.** A request to Claude Fable 5.1 contains 700,000 tokens of source code. Does it fit, and what is the longest possible output?

*Solution.* It fits. Claude Fable 5.1 and Claude Mythos 5.1 both launched with a 1M token context window by default, and output was capped at 128k tokens. Adaptive thinking is always on for both models.

**Problem 2.** One Claude Fable 5.1 turn reads 400,000 tokens from the prompt cache and produces 20,000 output tokens. Price those two parts.

*Solution.* Both models launched at $10 / $50 USD per MTok, the same as Claude Fable 5, with cache reads at $0.25 USD per MTok. The reads cost 0.4 × $0.25 = $0.10, and the output costs 0.02 × $50 = $1.00.

**Problem 3.** Can the $0.25 read rate go into a cost sheet as a constant for every model?

*Solution.* No. It equals 0.025x the base input price of these two models, and cache read prices differ by model. Cache write prices did not change at the launch.

**Problem 4.** A router moves a conversation from Claude Fable 5.1 to the earlier Claude Fable 5 and replays the history, including thinking blocks (the blocks that hold the model's reasoning). What happens to those blocks?

*Solution.* The API drops them. Thinking blocks from Claude Fable 5.1 or Claude Mythos 5.1 are preserved across turns only for the producing model or a newer one. With the `thinking-binding-controls-2026-08-01` beta header, the response lists dropped blocks in `input_transformations`.